**"Where the GPU work runs" in TOOLS.md**

"Where the GPU work runs" is the part of `TOOLS.md` that holds the cluster details for Binder Gauntlet's Route B on Kubernetes, the route that submits GPU steps as batch jobs. The user writes in the context, the namespace, the image, the GPU resource name, the node selector and tolerations, the storage class and a short run id. The guide's `TOOLS.md.example` file has the lines for these entries.